A communications coordinator at a hospital foundation works in an office where all staff messaging happens in Microsoft's workplace app. She has heard that the AI plugin her director wants comes set up for a different messenger, and she asks whether that rules it out.

In the marketing plugin from Anthropic's GitHub repository anthropics/knowledge-work-plugins, messaging tools belong to the Chat category, written in plugin files as the placeholder `~~chat`. Slack is the included MCP server for Chat, meaning the connector that the plugin's `.mcp.json` file pre-configures. Microsoft Teams is listed as another option for the same category. Because the plugin describes workflows by category rather than by product, `~~chat` stands for whichever chat tool the user connects. Her office can therefore fill the category with an MCP server for Microsoft Teams, while a team on Slack has its server included already.